**Q: Which Gusto tools does payroll-prep use for PTO balances, pay rates and last period's numbers?**

For balances, the payroll-prep skill in Anthropic's Small Business plugin uses `get_time_off_balances`, which gives available, accrued, used and pending time per policy and feeds the skill's over-balance check. Policy names require the time-off-policies scope; without that scope, the skill tells Claude to match on the policy uuid instead. The roster, rates and classifications come from `list_employees` and its compensations. For the prior-period comparison, `list_payrolls` and `get_payroll` supply the last processed run's per-person totals.